**Q: I'm trying out the Claude Code Action and figured I could just paste my Anthropic API key straight into the workflow YAML. That's an acceptable way to set `anthropic_api_key`, isn't it?**

It isn't. The Claude Code Action setup guide warns: "Never commit API keys directly to your repository! Always use GitHub Actions secrets." A literal value in the workflow file exposes the key, so never write this:

```yaml
# ❌ WRONG - Exposes your API key
anthropic_api_key: "sk-ant-..."
```

Store the key as a repository secret named `ANTHROPIC_API_KEY`, then have the workflow reference the secret:

```yaml
# ✅ CORRECT - Uses GitHub secrets
anthropic_api_key: ${{ secrets.ANTHROPIC_API_KEY }}
```

With the second form, the file that you commit contains the name of the secret rather than the key.